**I've used the Drive v3 `files.list` call for a while. Am I right that `GET /changes` also takes `driveId`, `includeItemsFromAllDrives` and `supportsAllDrives`?**

That's right. The Google Drive API v3 reference in the google-drive plugin of anthropics/claude-tag-plugins lists all three for `GET /changes`, the endpoint that fetches modifications made since a cursor. The cursor goes in `pageToken`, which is required. Besides it, the endpoint accepts eight parameters: `pageSize`, `includeRemoved`, `restrictToMyDrive`, `spaces`, `driveId`, `includeItemsFromAllDrives`, `supportsAllDrives` and `fields`. The same reference advises passing `fields=` on every request to select exactly the response fields you need, because the default field set is minimal, and using `fields=*` only when exploring, never in production loops.